**Our team issues the server certificate for our Claude Enterprise MCP tunnel, and it just expired. I assumed the setup component's renewal handles every install. Should I run it?**

No, those renewal steps are only for installs where the setup component issues the certificate. Since you issue it, you renew it yourself.

A second kind of install also skips them: an added Docker Compose host that copies its certificate from the first host. Don't renew there. Renew on the first host if its certificate needs that too, then copy the new certificate to the added host.

When the setup component is the issuer, the steps run in the cluster or on the first Docker Compose host. They begin by running setup again if the last setup run failed.